**What counts as "stale" in the Code Modernization status report, and what do I do about each case?**

The `modernize-status` command in Anthropic's Code Modernization plugin flags any artifact older than one it derives from:

- If the brief (`MODERNIZATION_BRIEF.md`) is older than `ASSESSMENT.md`, `topology.json` or `BUSINESS_RULES.md`, it no longer reflects discovery, so rerun `brief`.
- If an uplift's brief is older than `DELTA_CATALOG.md`, or there is no catalog, the phase order was decided without the version deltas, so rerun `brief`.
- If `TOPOLOGY.html` is older than `topology.json`, rerun the render step of `map`.
- If a `TRANSFORMATION_NOTES.md` is older than `BUSINESS_RULES.md`, that module may not implement the latest rules, and status lists which modules are affected.